The 2026 State of AI Agents Report, a guide on claude.com, takes up the question of whether AI adoption primarily displaces work or elevates it. It reads its survey data as suggesting the latter, with agents handling execution while humans focus on judgment, relationships and learning. The report recommends that organizations design agent deployments with that goal in mind, measuring not just task completion rates but whether people are working on progressively higher-leverage problems.